The comps-analysis skill in Anthropic's financial-services repository, within the market-researcher plugin, lists several formula mistakes to avoid in comparable company analyses. One is mixing market cap and enterprise value in formulas. Another is using different time periods for numerator and denominator, for example LTM (last twelve months) against quarterly. A third is hardcoding numbers into formulas instead of using cell references. The skill also warns against calculating averages of percentages incorrectly, noting that the median should be used.